Which requests can an organization's compliance settings turn away with a 403 in the Claude Compliance API? Two deletes can be refused, and both concern the new projects experience. Removing such a project goes through `DELETE /v1/compliance/apps/projects/{project_id}`. Removing a file belonging to such a project goes through `DELETE /v1/compliance/apps/chats/files/{claude_file_id}`. Code that wraps either call should allow for a `permission_error` even when the key's scopes are correct.